The "Connectors" menu in the Claude for Microsoft 365 add-in shows members only the MCP servers from the Enterprise Admin Console that the add-in uses. The built-in "Microsoft 365", "Web search", and "GitHub" servers are never among them. A server that the add-in doesn't use is simply hidden, and no explanation appears in the add-in or in the console. When no server is usable, the menu is either missing or reads "No connectors available".